# Questions and Answers on plugin-dev's Skill Creation Process

**What is the Skill Creation Process?**
It is the procedure that the skill-development skill, found in the plugin-dev plugin of the GitHub repository anthropics/claude-plugins-official, lays out for building skills for Claude Code plugins. It opens with four steps: understanding the skill with concrete examples, planning the reusable skill contents, creating the skill structure, and editing the skill.

**Can the steps be reordered or dropped?**
They are to be followed in order. Skipping one needs a clear reason why it is not applicable.

**What should Claude ask a user at the start?**
Suggested questions cover the functionality to support and examples of how the skill would be used, along with "What would a user say that should trigger this skill?" The skill-development skill tells Claude to avoid packing too many questions into one message, because that can overwhelm users. The most important questions come first, with follow-ups as needed.

**What must SKILL.md answer?**
SKILL.md, the skill's required instruction file, is completed by answering three questions. What is the skill's purpose, in a few sentences? When should it be used? How should Claude use it in practice? The answer to the second goes in the frontmatter description with specific triggers.

**How are bundled files made known to Claude?**
Every reusable resource should be referenced in SKILL.md. The example given is an "Additional Resources" heading that lists "Reference Files" in `references/` and "Example Files" in `examples/`.

**What writing style applies?**
Instructions are verb-first, in imperative/infinitive form, and avoid the second person. "To accomplish X, do Y" is preferred to "You should do X" and "If you need to do X", since objective instructional language maintains consistency and clarity for AI consumption.